**Quick curl one-liner to dump my org's members? Not sure how to pass the key.**

Call the Claude API's List Users endpoint, `GET /v1/organizations/users`, and send your API key as a Bearer token in the `Authorization` header:

```bash
curl https://api.anthropic.com/v1/organizations/users \
    -H 'anthropic-version: 2026-10-21' \
    -H "Authorization: Bearer $ANTHROPIC_API_KEY"
```

The command reads the key from the `ANTHROPIC_API_KEY` environment variable, so set that first. The `anthropic-version` header, here `2026-10-21`, is optional on this endpoint. No request body or query parameters are needed. A successful `200` response is JSON with the members in a `data` array, 20 per page by default, and a `has_more` boolean that shows whether further results remain.